**Q: Which financial reports can I get from QuickBooks through Claude, and do I need special commands?**

Plain language is enough. With the Intuit QuickBooks Plugin, which brings QuickBooks Online work into Claude, you ask for the report you want in ordinary words. Its Claude marketplace listing names these examples: profit and loss, balance sheet, cash flow, trial balance and general ledger, along with aging reports for Accounts Receivable (A/R) and Accounts Payable (A/P). A request such as "Show me my A/R aging" or "Run a trial balance" is the kind of wording the plugin is meant to take.